**Q: Who's "Claude on Google Cloud" meant for? I build web apps and have never shipped anything with AI in it.**

You match the intended audience. The Claude Academy course "Claude on Google Cloud" is aimed at developers who want to add AI features to their apps. Its listed prerequisites are about programming and account access: proficiency in Python, basic knowledge of handling JSON data, a Google Cloud account with Agent Platform access, and a Claude API key. Prior AI experience isn't among them. The course opens with fundamentals such as API authentication and basic requests, then builds toward tool use, retrieval augmented generation and agents. Check your Python first if your web work is mostly in another language, because Python proficiency is expected.